**Q: What does the S&P Global tear-sheet skill consider the most valuable part of a tear sheet?**

Its synthesis sections. Content Quality Rule 13 of the skill calls them "the differentiator" and names four: Strategic Fit Analysis, Integration Considerations, Conversation Starters and Business Overview paragraphs. According to the skill, these are where the tear sheet earns its value. The rule asks Claude for analytical reasoning that connects data points into a narrative, and it sets a clear lower bound by saying that "listing company names without context is not synthesis." A bare roster of customers or competitors would therefore fall short in one of these sections, even if every name came from S&P Capital IQ.